During code review, a team lead notices that a colleague's Zoom integration returns from `main` the moment sign-in fails, leaving everything it created still allocated. She wants one teardown routine used on every exit after startup. The authentication guide for the Zoom Windows Meeting SDK, shipped in the Zoom plugin for Claude in anthropics/knowledge-work-plugins, shows a `Cleanup()` function. When the auth service exists, it calls `DestroyAuthService(g_authService)` and resets the pointer to `nullptr`; after that it calls `CleanUPSDK()`.

```cpp
void Cleanup() {
    if (g_authService) {
        DestroyAuthService(g_authService);
        g_authService = nullptr;
    }
    CleanUPSDK();
}

int main() {
    if (!InitializeSDK()) {
        return 1;
    }
    if (!AuthenticateSDK(jwt_token)) {
        Cleanup();
        return 1;
    }
    if (!WaitForAuthentication()) {
        Cleanup();
        return 1;
    }
    // ... use SDK ...
    Cleanup();
    return 0;
}
```

The example runs `Cleanup()` if `AuthenticateSDK` fails, if `WaitForAuthentication` fails, and once more before a successful exit.